CORS headers were the mechanism behind browser support for the Claude API SDK. On August 22, 2024, Anthropic began returning these headers in API responses, and that change is what made usage of the SDK in browsers supported. The developer had a step to take as well, which was to enable the feature in the SDK instantiation:

```
dangerouslyAllowBrowser: true
```